Occasionally Devin's MCP client asks about a background job so quickly that the server has not finished setting it up, so he added a short sleep before the first check. The Model Context Protocol proposal SEP-1686 (Tasks, created 2025-10-20) names this race condition, in which a requestor polls for a task before the receiver has finished creating it, and resolves it with a message. The receiver sends `notifications/tasks/created` immediately after creating the task, which signals that the task is ready to be queried via `tasks/get`. Devin can drop the sleep, wait for the notification whose `modelcontextprotocol.io/related-task` metadata carries his task ID, and then send his first `tasks/get`. The proposal records the experimental `2025-11-25` tasks feature; authoritative requirements are in the current MCP specification.